A daily script at a marine-charter company prints one line per storage bucket connected to Anthropic. This morning, one bucket reads unhealthy, and another reads healthy with a check date three days back. No alert arrived for either.

Both lines need action. The script is the catch-up check for customer-owned storage events from organization webhooks (beta, Claude API): list the buckets and examine each one that Anthropic's daily check covers.

- **`status.healthy` is `false`:** respond as for a storage event. Tell the Anthropic account team at once, one time per failure, follow the steps for a bucket that stopped working, and get the bucket again about a day after `status.last_checked_at`.
- **`status.last_checked_at` is more than 2 days old:** tell the account team. That timestamp stops moving when checks reach no result, which a removed or changed IAM role can cause.